The file handler in a hiking-trail guide generator crashed when Claude asked for `src/`. Its author had assumed that every path would point to a file.

In the Claude API's text editor tool (`text_editor_20250728`, named `str_replace_based_edit_tool`), the `view` command covers both files and directories. Claude's request arrives in the Messages API response as a `tool_use` content block whose `input` holds the `command` and the `path`. The application extracts the path, then reads the contents of a file or lists the contents of a directory. In Python:

```python
import os

def run_view(path):
    if os.path.isdir(path):
        return "\n".join(os.listdir(path))
    with open(path) as f:
        return f.read()
```

The optional `view_range` parameter, a start and an end line number, applies only to files. If the tool definition sets `max_characters` (`text_editor_20250728` and later only), the handler also truncates file contents to that length.